# How MCP Clients and Servers Handle JSON Schema

The Model Context Protocol (MCP) uses JSON Schema for validation throughout the protocol. JSON Schema exists in several versions, called dialects, and a schema can name its dialect in a `$schema` field. Revision 2026-07-28 of the MCP specification sets out how implementations deal with dialects and with references between schemas.

**The default dialect.** A schema with no `$schema` field is read as JSON Schema 2020-12, and both clients and servers MUST support 2020-12 for such schemas. They SHOULD also document which dialects they support.

**Validation.** Every schema MUST be valid under its dialect, whether declared or default, and clients and servers MUST validate it against that dialect. When a schema declares a dialect that the implementation does not support, the implementation MUST respond gracefully with an appropriate error saying that the dialect is unsupported. The schema below declares draft-07, so it is either validated as draft-07 or answered with that error:

```json
{
  "$schema": "http://json-schema.org/draft-07/schema#",
  "type": "object",
  "properties": { "name": { "type": "string" } },
  "required": ["name"]
}
```

**References.** The `$ref` keyword points at another schema, and 2020-12 allows it to hold an absolute URI. MCP is stricter than the dialect: implementations MUST NOT automatically dereference a `$ref` that resolves to a network URI. The rule also covers a relative value such as `address.json` under an `https:` `$id`. If an unresolved external `$ref` makes a schema fail validation, the schema SHOULD be rejected rather than quietly treated as permissive.

**Opt-in fetching.** An implementation MAY provide a mode that fetches non-local references, but that mode MUST be off by default. It SHOULD enforce a host allowlist (or, at minimum, reject loopback, link-local and private network addresses), apply timeouts and size limits, and log the URIs it dereferences.